When announcing the Claude Team plan on May 1, 2024, Anthropic said it would release additional collaboration features in the coming weeks. It named three: citations from reliable sources to verify AI-generated claims, integrations with data repositories like codebases or CRMs, and iterating with colleagues on AI-generated documents or projects. Anthropic presented these as planned releases and said it would deliver them while maintaining the highest standards of security and safety.